# How to Enable a Server Channel for the Claude Code Discord Plugin

The Discord plugin for Claude Code, from Anthropic's claude-plugins-official repository, leaves guild channels (channels inside a Discord server) off by default. Each one has to be opted in on its own.

**1. Copy the channel's ID.** Discord's numeric IDs are called snowflakes. Turn on **User Settings → Advanced → Developer Mode**, right-click the channel and choose Copy Channel ID. The plugin keys on the channel snowflake, not the guild ID.

**2. Add the channel.**

```
/discord:access group add 846209781206941736
```

Threads inherit their parent channel's opt-in, so they need no entry of their own.

**3. Decide what wakes the bot.** The default is `requireMention: true`, under which the bot responds only when @mentioned or replied to. To have it process every message in the channel, pass `--no-mention`. To limit which members can trigger it, pass `--allow` with their IDs, which come from right-clicking a user and choosing **Copy User ID**. Your own ID is available by right-clicking your avatar in the lower-left.

```
/discord:access group add 846209781206941736 --no-mention
/discord:access group add 846209781206941736 --allow 184695080709324800,221773638772129792
```

**4. Optionally add a nickname trigger.** Where `requireMention: true` holds, three things trigger the bot: a structured `@botname` mention typed through Discord's autocomplete, a reply to one of the bot's recent messages, or a match against any regex in `mentionPatterns`.

```
/discord:access set mentionPatterns '["^hey claude\\b", "\\bassistant\\b"]'
```

**5. Remove the channel when it is no longer wanted.**

```
/discord:access group rm 846209781206941736
```